**The Value tab in Claude Code analytics**

The Value tab of Analytics > Claude Code, on Claude Team and Enterprise plans, shows estimated productivity lift, time recovered (annual), cost per commit, cost per PR, cost per session, top spenders, spend concentration, automation leverage, observed metrics and calibrations. Every formula on the tab is shown inline. The inputs to those formulas can be adjusted to match the organization's assumptions.